**Q: My understanding is that when I choose "always allow" in Claude Code inside a git worktree, the approval belongs to that worktree only, so I have to grant it again in the next one. Still true?**

Not since Claude Code 2.1.211. That release changed where "always allow" permission rules are saved: they now go at the repository root. As a result, an approval that you grant while working in a git worktree persists across sessions and across worktrees. If you approve a command with "always allow" in one worktree and later start a new session in another worktree of the same repository, the rule saved at the repository root is still in place.